`anthropic-sdk-java`, found at github.com/anthropics/anthropic-sdk-java, is the repository of Anthropic's official Java SDK for the Claude API. The SDK was released in alpha on December 17, 2024, and moved from alpha to beta on January 31, 2025. Its first stable release followed on March 31, 2025.